Round one, round two, round three, each showing what was attempted: that sequence is all a plot may contain on a custom results page for an eval hillclimb, where a Claude app is changed and re-scored round after round. Anything that was not tried stays out of the picture, and the rounds keep their order. The builder of the page, which supplements `report.html`, may also skip the drawing entirely, since the chart is an optional element.